Among the features that combine with Claude's PDF support, the Message Batches API is the one meant for volume. It processes many PDFs in one request, so an application submits a whole set of documents and prompts together. Batches run asynchronously: Claude's answers are not available at submission time, and the application retrieves the results once processing of the batch ends.